Claude Code has a role in model validation in Anthropic's guide "The AI investment firm", within the chapter on middle-office risk management. Working with read-only access, Claude Code reproduces model results and compares the documentation against the code. The guide describes both tasks as work done for validation reports, under its use case of validating models and monitoring counterparties.